**The Vertex client of the Anthropic Python SDK in 2024**

Vertex support in the Anthropic Python SDK, which covers Google Vertex, stopped being in private beta in version 0.21.0 on 2024-03-19. The Vertex client then gained a credentials argument in version 0.30.0 (2024-06-26), followed by the `copy` and `with_options` methods in version 0.31.0 (2024-07-10).